**Why the software engineering chunk goes into the prompt**

The software engineering chunk is the text placed in Claude's prompt in the retrieval-augmented generation (RAG) example of the Claude Academy course on Claude with Google Cloud's Vertex AI. The example document has two chunks, one on medical research and one on software engineering. The pipeline picks the second because it is the most relevant context for a user who asked about software engineering. Relevance is measured with cosine similarity, the cosine of the angle between two embedding vectors, where 1.0 means the vectors point in exactly the same direction.